# Troubleshooting the Microsoft 365 connector in Claude Desktop

These entries are for administrators who manage the connector through the **Microsoft 365** card on the Claude for Government Config page.

**The card is saved, but a member doesn't see the connector.**
Delivery happens the next time Claude Desktop starts or the member signs in to Claude for Government. Ask the member to restart the app or sign in again.

**Nobody can sign in after a change under Access.**
Look at whether `ChannelMessage.Read.All` or `OnlineMeetingTranscript.Read.All` (the permission for reading meeting transcripts) was selected in **Access**, the picker of Microsoft Graph permissions requested at sign-in. Requesting either one breaks sign-in for all members until an administrator completes **Grant admin consent** on the app registration in Microsoft Entra. A tenant policy that lets users consent for themselves makes no difference to these two. Add the permission under **API permissions** and grant admin consent.

**Sign-in works, but OneDrive or SharePoint files don't download.**
The sign-in and Microsoft Graph hosts aren't the only ones involved. Member devices must also reach the Microsoft tenant's SharePoint and OneDrive hosts, so add those to the outbound rules.

**Only Word, PowerPoint and other Office documents fail.**
Office documents have one more network requirement: `*.svc.ms`. Microsoft lists it with its SharePoint and OneDrive endpoints for the Commercial and GCC, GCC-High, and DoD clouds.

**Dates in requests follow UTC.**
`MailboxSettings.Read` isn't a Default permission, so it may be missing. It lets Claude read the time zone of the member's mailbox, after which dates in requests follow the member's local time. Select it under **Access** and approve it in Entra.